A usage limit is sometimes lifted ahead of its reset. So that Claude Code's unattended retry mode, `CLAUDE_CODE_RETRY_WATCHDOG`, can pick up on an early lift of this kind, Anthropic shipped a companion option in release 2.1.305 of its agentic coding tool. That option is named `CLAUDE_CODE_RETRY_WATCHDOG_USAGE_LIMIT_RECHECK_MS`.